**Q: I wrote `Read(/Users/alice/file)` in a Claude Code rule. That's a full absolute path, so why doesn't it match?**

Claude Code doesn't treat it as absolute. In `Read` and `Edit` rules, a single leading slash anchors the pattern at the settings source, meaning a directory tied to wherever the rule is defined, and not at the filesystem root. In project settings, your rule points to `<primary working directory>/Users/alice/file`.

Add a second slash to get a true absolute path: `Read(//Users/alice/file)`. The same applies to edits. To allow changes to `/tmp/scratch.txt`, write this:

```json
{
  "permissions": {
    "allow": ["Edit(//tmp/scratch.txt)"]
  }
}
```

For files under your home directory, a `~/` pattern such as `Read(~/.zshrc)` also works.